**Old encouragement on a more proactive model**

A system prompt from an earlier Claude generation may contain lines like "always be exhaustive" or "use your tools at every opportunity." Such guidance was needed for previous models, but Claude 4.6 models take more initiative on their own and might overtrigger when they read it. The fix during migration is to dial that language down. Instructions of this kind, which press for thoroughness or aggressive tool use, go by the name anti-laziness prompting.